`AUTOFIX_MAX_ACTIVE` and `AUTOFIX_MAX_USD` are limits in the Sentry autofix quickstart for Claude Managed Agents. With `AUTOFIX_MAX_ACTIVE` sessions in flight, a new issue is skipped with "fixes are already running", and Sentry does not redeliver it. Raise the limit, or run the issue once there is room:

```bash
npm run fix -- <SHORT-ID>
```

A session that hits `AUTOFIX_MAX_USD` ends `failed` with the note `stopped: budget_reached`. Raising that paused session's budget in the Console resumes it.